A general counsel oversees three small groups: one reviews launches, one covers privacy, and one governs AI use. He worries that a question belonging to one group will land on another's desk and go unnoticed.

Anthropic's claude-for-legal repository addresses this with what the `ai-governance-legal` README calls a "plugin triangle". The product counsel, privacy and AI governance plugins are designed to work together, and AI governance is the third leg.

The handoff between them is explicit. Each plugin flags when another one is needed and states what question to answer there. If the product counsel plugin detects an AI component in a launch, for instance, it hands off to `/ai-governance-legal:use-case-triage` and `/ai-governance-legal:aia-generation`. The lawyer is told both where the issue belongs and what to ask. Handoffs to `/privacy-legal:pia-generation` apply only if that plugin is installed.